Noor, a junior frontend developer, notices that her teammates' pull requests get feedback from Claude while hers gets none. She opened it as a draft so that nobody would merge it by accident, and she now suspects the setup is broken.

Her team selected the pull request review workflow when running `/install-github-app`, the Claude Code command that sets up the Claude Code GitHub Action. With that workflow installed, Claude posts each review on the pull request itself, which is where her teammates see theirs. Claude does not review everything, though. It skips some pull requests, and drafts are one such case. A silent draft is therefore expected behavior for the review workflow. Since drafts are only one example of what gets skipped, a missing review elsewhere does not by itself mean the installation failed either.